**Q: First time trying the computer-use-best-practices demo, and the setup check says my API key is missing. I figure I paste the key into the chat and Claude fills in the file for me?**

That is the opposite of what the demo's `first-run` skill, in Anthropic's claude-quickstarts repository, prescribes. When `ANTHROPIC_API_KEY` is missing, the skill tells Claude to copy `.env.example` to `.env` and ask the user to open the new file in their own editor and paste the key there. Claude is instructed not to ask for the key in chat and not to edit `.env` on the user's behalf. It then waits until the user confirms that the key is in place. The key must never appear in the conversation or in Claude's context.